**Progress update block type, listed by model ID**

A progress update is a note that Claude writes between tool calls, and the feature is in beta on the Claude API. Nine models deliver these notes in `thinking` blocks:

- Opus: `claude-opus-5-6`, `claude-opus-5-5`
- Sonnet: `claude-sonnet-5-6`, `claude-sonnet-5-5`
- Fable: `claude-fable-5-2`, `claude-fable-5-1`, `claude-fable-5`
- Mythos: `claude-mythos-5-2`, `claude-mythos-5-1`

Any model outside the list puts such notes in `text` blocks. Three of the listed models, Claude Opus 5.6, Claude Sonnet 5.6 and Claude Sonnet 5.5, still use `text` for their shorter remarks.